**Q: We got an `org_security_control_attestation_updated` event, but none of our admins remember touching anything. Doesn't this event always mean an admin did something?**

Not always. In the Compliance API's activity feed (`GET /v1/compliance/activities`), `org_security_control_attestation_updated` covers five cases for the organization's attestation for a security control. Four are administrator actions: the attestation was recorded, changed, renewed or cleared. The fifth is that the attestation was ended automatically, so the event can appear when no administrator acted.

You can list these events on their own to review the sequence:

```http
GET /v1/compliance/activities?activity_types[]=org_security_control_attestation_updated
```